**Symbols in Sorbet, literals in RBS**

Ruby projects that type-check against Claude Ruby SDK v2, the version for API version `2026-10-21`, see narrower types on required `type` fields with one possible value. RBS types such a field as a literal like `:text`, and Sorbet types it as `Symbol`. A string therefore fails in Sorbet: change `.new(type: "text")` to `.new(type: :text)`, or omit `type:`. Strings were accepted earlier through `Type::OrSymbol`, which is removed together with `Type::TaggedSymbol` and, in RBS, the per-class `type_` alias.